**`This call was interrupted before it returned a result`**

In Claude Code, this message means that a call was cut off and no result came back from it. What to do depends on whether the result still matters. If you still need it, ask Claude to run the call again. The message and this recovery apply to the Claude Code CLI, the Desktop app and cloud sessions, since all three wrap the same CLI.